Calls made by a TypeScript listener in the Claude Agent SDK email-agent demo (anthropics/claude-agent-sdk-demos) end up in different places. `addLabel()` and archiving reach the IMAP Manager, `updateEmailFlags()` reaches the database, and `callAgent()` reaches Claude subagents that answer with structured output. The IMAP Manager and database make up the email layer, the subagents the AI layer, and listeners like Newsletter Archiver, Priority Detector and Finance Labeler the code layer. The router among them is ListenerContext, which shares the SDK layer with ListenersManager.